The billing or account issue template in the `/draft-response` skill (customer-support plugin, Anthropic's knowledge-work-plugins repository) opens by acknowledging that billing issues need prompt attention. It then gives a clear factual explanation of what happened and the impact on the account, such as charges or access, and lists the fixing actions with a timeline. One of two lines follows: the issue has been corrected and the change will show within a stated timeframe, or, if investigation is needed, the issue is being escalated to the billing team with an update by a specific date.